A university IT technician is setting up an HTTP client for a script that manages virtual open days, and he has to decide what address every request should start with. According to the Zoom Events API reference in the partner-built Zoom plugin, part of Anthropic's knowledge-work-plugins repository, the base URL is `https://api.zoom.us/v2`. The endpoints for events, files and hubs all sit under the `/zoom_events` path prefix, so he stores the base URL once and appends each path to it:

```
GET  https://api.zoom.us/v2/zoom_events/events
POST https://api.zoom.us/v2/zoom_events/files
GET  https://api.zoom.us/v2/zoom_events/hubs
```

The first request lists events, the second uploads an events file, and the third lists hubs. For how requests are authenticated, the reference points to a separate file, `authentication.md`.